A developer who maintains a web application starts most mornings the same way: she opens her laptop, reads through the repository, and only then begins turning what she finds into changes for review. She wonders whether her coding assistant could begin that work on its own, without waiting for her to sit down and ask.

Anthropic's Code with Claude session on proactive agent workflows describes a Claude Code feature aimed at this, called routines. In the words of the session's abstract, routines "turn Claude Code into a proactive teammate that reads your repo and opens a PR before you've opened your laptop." A PR is a pull request, a proposed set of changes submitted for review. As the abstract describes it, Claude Code acts first: it reads the repository and opens the pull request, so the proposal exists before she has started her day.